A podcast-hosting startup wants Claude to tidy folders of audio files on a server. Its prototype asks Claude to print shell commands in ordinary text, then extracts them with a fragile regular expression.

The Claude API bash tool replaces that parsing, since Claude returns each command in a structured `tool_use` block for the application to run. The tool's current version is `bash_20250124`, and it requires no beta header. In the Python SDK it is enabled through the `tools` argument of `client.messages.create`:

```python
client = anthropic.Anthropic()

response = client.messages.create(
    model="claude-opus-5-6",
    max_tokens=1024,
    tools=[{"type": "bash_20250124", "name": "bash"}],
    messages=[
        {"role": "user", "content": "List the audio files in the current directory."}
    ],
)
```

The startup's server then executes the requested command and reports the output in a `tool_result` block.